A freelance engineer building a Mac app for remote music lessons has installed the Zoom plugin for Claude. He wants to call the macOS video guidance directly, the way he calls `/debug-zoom`, and wonders whether it is meant to be used that way.

The answer is in the header of the `zoom-video-sdk-macos` skill, part of the partner-built Zoom plugin in Anthropic's `knowledge-work-plugins` repository. The skill is marked as not invocable by the user, and it lists five trigger phrases:

```yaml
name: zoom-video-sdk-macos
user-invocable: false
triggers:
  - "video sdk macos"
  - "zoom video mac"
  - "macos custom video"
  - "mac desktop video sdk"
  - "video sdk cocoa"
```

The setting `user-invocable: false` marks it as something he does not invoke himself. The trigger phrases name the topic it covers, which is the Zoom Video SDK for macOS native desktop apps.